**Q: My understanding is that in the k12-lesson-differentiation skill, the exit ticket is written once and referenced from each worksheet rather than copied into all of them. Correct?**

Yes. In the `differentiation.json` file that Anthropic's k12-lesson-differentiation skill has Claude write, anything that appears in more than one document is registered once in the `shared` block under a chosen key. That covers the standard, the task set, the exit ticket, vocabulary, sentence supports and misconceptions. Each document pulls the content in with a `from_shared` block. The exit ticket is registered as `exit_ticket`, so a document references it like this:

```json
{"type": "from_shared", "key": "exit_ticket"}
```

With one copy of the wording, the teacher plan and the tier worksheets cannot drift apart.